**Q: I've built a lot of monitoring templates over the years. Which financial metrics does the portfolio-monitoring skill in Anthropic's anthropics/financial-services repository cover?**

The skill, in the valuation-reviewer agent plugin, lists seven lines of financial KPIs (key performance indicators) and says to adapt its metrics to the company's sector:

- Revenue vs. budget, in both $ and %
- EBITDA and EBITDA margin vs. budget
- Cash balance and net debt
- Leverage ratio
- Interest coverage ratio
- Capex vs. budget
- Free cash flow

These are tracked in the second step of its workflow, "KPI Extraction & Variance Analysis". Revenue, EBITDA and capex are the lines explicitly measured against budget. A separate list covers operational KPIs such as customer count and employee headcount.